`JSONRPCResponse` is the Model Context Protocol (MCP) 2026-07-28 type for a response to a request. It contains either the result or an error, and the schema expresses this as a union of two interfaces. `JSONRPCResultResponse` is the successful, non-error form, and `JSONRPCErrorResponse` is the form that indicates an error occurred.

```typescript
type JSONRPCResponse = JSONRPCResultResponse | JSONRPCErrorResponse;
```